**Decision guide: hybrid search or reranking on top of contextual embeddings?**

A RAG pipeline for Claude that already uses contextual embeddings (chunks embedded together with generated context) can be extended in two ways shown in the Claude Cookbook guide "Enhancing RAG with contextual retrieval" (September 13, 2024). The figures below come from its 248 codebase queries. Pass@k measures how often the correct chunks appear in the first k results.

**Baseline.** Contextual embeddings alone reached 92.34% Pass@10, leaving 7.66% failures.

**Option 1: Contextual BM25 hybrid search.** This adds Elasticsearch BM25 alongside the embeddings. The printed evaluation reported 88.86% at Pass@5, 92.31% at Pass@10 and 95.23% at Pass@20. The surrounding text cited 93.21% for Pass@10 instead, so the two figures for that cutoff disagree.

**Option 2: Reranking.** A reranking model rescores a larger pool of candidates. The guide expected Pass@10 of about 95%, a gain of 2-3% that brings failures down to roughly 5%. The cost is latency of about 100-200ms more per query, varying with the size of the candidate set.

Reranking suits a system where fewer missed chunks matter more than that added delay. The delay has a simple cause: embeddings and BM25 are tuned to search millions of documents quickly, whereas reranking models run slower and use the time for more accurate, deeper analysis of a short list.

Read the comparison with one caution. To keep the pipeline simpler, the guide's reranking example was layered on contextual embeddings only, without the BM25 hybrid step. The figure of about 95% therefore describes embeddings plus reranking, and it is not a measurement of hybrid search and reranking combined.